Reviewing a colleague's change to a newsroom research agent, Daniel notices that one web-fetching setting is written as a bare word while an older version wrapped it in braces. He asks whether the meaning changed.

It did not. The Claude Managed Agents beta API defines `BetaManagedAgentsWebFetchURLSourceShorthand`, the string form of a `url_sources` value. The `url_sources` values say which sources contribute URLs that the web_fetch tool may fetch. The shorthand has two possible strings, "all" and "none", and each stands for an object that has no field other than its type. These two values are equivalent:

```json
"all"
```

```json
{"type": "all"}
```

Likewise, "none" means `{"type": "none"}`. The shorthand offers only those two words, so a tool filter whose type is "only" or "except" is written as an object.